**I've been using my Admin API key for org management scripts, so I assumed it would also let me change a service account's workspace role. Am I missing something?**

Yes. The Update Service Account Workspace Member endpoint in the Claude API's beta organization API does not accept Admin API keys. It needs an OAuth access token that has the `org:admin` scope. There are two ways to get one: log in from the command line, or obtain the token through a workload identity federation (WIF) rule. The command-line login is:

```bash
ant auth login --scope org:admin
```

Send the resulting token as the bearer credential in the `Authorization` header of `POST /v1/organizations/workspaces/{workspace_id}/service_accounts/{service_account_id}`.